ASC 450 reserves, board memos, oversight of outside counsel and settlement-authority ladders that run up to a general counsel belong to the in-house world, and Anthropic's litigation-legal plugin (claude-for-legal repository) does not apply them to a solo practitioner. Its setup interview asks such a lawyer about caseload, client expectations, retainer or contingency economics and office management. This branch of the `/cold-start-interview` skill is the Solo path. A user with the role `solo` completes it and continues into the Firm-associate path, whereas the `in-house` and `firm-associate` roles bypass it.